# Pre-release checklist for a Rust command-line tool that calls Claude

Run through these items before shipping a tool built on the Claude API Rust SDK. Each one names something to search for in the code.

**1. Compare every `max_tokens` with 21,333.** Find each call to `create()` and note the limit on its params. Any value above 21,333 belongs on `create_stream()`, because under the default timeout `create()` fails before the request is sent. If users can set the limit with a flag, test a number past that threshold.

**2. Confirm that live text is flushed.** A text delta is one fragment of Claude's reply. For each fragment to appear on arrival, the print should be followed by a flush, and the `Write` trait should be imported at the top of the file:

```rust
use std::io::Write;

// inside the loop over stream events
if let Some(text) = event.text_delta() {
    print!("{text}");
    std::io::stdout().flush()?;
}
```

**3. Decide what the user sees when a stream breaks.** Once a stream has begun, the SDK makes no further attempt on the tool's behalf. A failure partway through surfaces in your code, possibly after several paragraphs have been printed. Write down whether the tool reports the failure and exits or offers to send the request again.

**4. Recognize API errors that arrive mid-stream.** Search the error handling for `anthropic::StreamError::Event`, which is how the SDK represents an API error in the middle of a stream. Its `kind()` method is available to the handler, for example when writing a log line. Don't expect an automatic retry after this error either.

**5. Try the tool in a real terminal.** Ask for a long reply and watch whether the words appear progressively.